**What's the smallest scope for a key that only reads custom roles on Claude Enterprise?**

Give it `read:members`. That one scope covers all three custom-role reads in the Admin API for a Claude Enterprise organization:

- `GET /v1/organizations/rbac_roles` lists the roles.
- `GET /v1/organizations/rbac_roles/{rbac_role_id}` returns one role.
- `GET /v1/organizations/rbac_roles/{rbac_role_id}/permissions` lists what a role grants.

The key must be an Enterprise Admin API key, and an organization-level key works for these calls. What comes back is your own organization's role catalog. Keep in mind that `read:members` also allows the member and invite `GET` endpoints. If you already hold a key with the read-only `read:org_audit` scope, it can call these `GET` endpoints too.